**Which RailCore tools deal with trains, stations and schedules? Exact names, please.**

The RailCore connector, which gives Claude live and timetable data for Indian Railways, lists these tools in that area. For lookups there are `find_train`, `find_station`, `find_trains_between` and `stations_near`. Running and schedule information comes under `get_live_train_status`, `get_station_board` and `get_train_schedule`. The group is completed by `get_coach_position`, `food_at_halts`, `accessibility_help` and `rush_signal`. Live positions can lag by a few minutes, and every RailCore answer says when it was last updated.